A limit reset in Claude is an offer that eligible plans receive occasionally. Using it restores usage, and what comes back depends on the type of reset shown on the offer. There are three types: the five-hour reset, which applies to the five-hour session limit; the weekly reset, which applies to the weekly usage limit; and the Fable limit reset, which returns weekly usage spent on Fable models and refills the five-hour limit if the account has one.